`response_inclusion` is a Claude API web search parameter that requires `web_search_20260318` or later and defaults to `"full"`. It governs how search result blocks appear when a completed code execution call in the same response consumed them. The value `"excluded"` removes those nested `server_tool_use` and result block pairs from the response altogether, which suits agentic workflows with no use for the raw search content.

```json
{
  "tools": [
    {
      "type": "web_search_20260318",
      "name": "web_search",
      "response_inclusion": "excluded"
    }
  ]
}
```